**Does my stop-reason switch statement need a new case for Claude Sonnet 5.6?**

*We extract invoice fields with structured outputs and also run a few strict tools.*

Yes, add `schema_enforcement_failed`. Claude Sonnet 5.6 can attach this stop reason to a response that doesn't match your schema. Such mismatches are rare, and Claude Sonnet 5.5 never returns the value, so older code probably lacks a branch for it. It applies to both features you use: structured outputs and strict tool use.

Order matters. Read the stop reason and handle the failure first, and only then parse the JSON or run the strict tool call. If any of your traffic goes through Amazon Bedrock, expect an error there in place of the stop reason, and handle that path too.